Cutting the number of files that Claude Code has to search helps on WSL, where disk read penalties across file systems can produce fewer matches than expected. You do this through the wording of the request. A prompt such as "Find use of md5 hash in JS files" restricts the file type, while "Search for JWT validation logic in the auth-service package" restricts the location. Both are more specific searches, the first of the suggested fixes for weak WSL search results.